Subagents change how an agent's wait adds up. On the Claude API, each subagent is a separate request with its own context, and it hands back only its finding. When a task's subtasks are independent, they can run as subagents concurrently, and the task then waits for the slowest piece instead of the total of all pieces. The speedup can come with added cost, since every subagent reads a context of its own.